A knowledge manager at a manufacturer is reviewing one document stored in a Claude project. Sometimes he needs to read it, sometimes he only wants facts about it without pulling the full text, and occasionally it has to be removed.

The Claude Compliance API handles project documents by document ID, with three calls:

```
GET /v1/compliance/apps/projects/documents/{document_id}
GET /v1/compliance/apps/projects/documents/{document_id}/metadata
DELETE /v1/compliance/apps/projects/documents/{document_id}
```

The first is the "Get project document content" call, which gets detailed information for a specific project document. The second, with `/metadata` appended, returns the document's metadata without the content body, which suits the times he does not need the text. The third deletes the document for compliance purposes. None of these paths includes a project ID; `{document_id}` is the only value he fills in.